A warehouse operator needs extra inventory analysts for a busy season. Its counsel is weighing two routes: taking people from an outside agency, or contracting with a firm that employs its own staff.

The worker-classification skill in the employment-legal plugin of Anthropic's claude-for-legal repository describes both. A temp via staffing agency is on the agency's payroll, and the company is the agency's client. The skill warns that co-employment risk exists if the company exercises day-to-day control, and it tells Claude to research the applicable joint-employer standard if relevant.

A Vendor/SOW arrangement is a company-to-company engagement in which the worker is employed by the vendor entity. The skill calls this the "cleanest structure if facts support it," so the label depends on what the intake facts and the researched tests show. Counsel can test either proposal with `/employment-legal:worker-classification` before the work starts.